# How to set up a new hire's forms, payroll and accounts with hiring-screener

These steps follow the onboarding reference of the hiring-screener skill in Anthropic's Small Business plugin.

1. **Check the country.** The right-to-work and tax-withholding forms depend on `Country` in the `## Business context` block. A US hire needs the I-9 and supporting documents, plus the W-4 and its state equivalent. Elsewhere the local equivalents take their place.

2. **List the rest of the paperwork.** The checklist's paperwork group also includes the offer letter, employment agreement, direct deposit, emergency contact and any policy acknowledgments. Add what the role demands: a driving role calls for a driving record consent, and certification copies are collected where the work requires them.

3. **Fill in payroll and benefits.** This group has the employee record, pay rate, pay schedule, classification, tax withholding, benefits enrollment with its deadline, and the start of paid time off (PTO) accrual.

4. **Review the six handoff values.** Before anything passes to the `payroll-prep` skill and Gusto, Claude is to show the owner these:
   - legal name
   - start date
   - pay rate and basis
   - classification (employee or contractor, exempt or non-exempt)
   - work location
   - pay schedule

5. **Say yes to each value.** The skill tells Claude never to create a payroll record automatically, and to hand off only after the owner's explicit yes on every value. The stated reason is that wage, classification and start date carry legal and tax consequences, and undoing a misclassification months later is expensive.

6. **List access and accounts.** This group covers email, phone, any software the hire needs, building or shop keys, the alarm code, vehicle assignment and fuel card.